**Our company is on Claude Enterprise with Zero Data Retention for Claude Code. Last I heard, that meant we couldn't use artifacts at all. Is that still the case?**

No, that has changed. Artifacts were previously unavailable to Claude Enterprise organizations with Zero Data Retention (ZDR) for Claude Code, but Anthropic's Claude changelog announced that these organizations can now use them. The two places where they work are chat and Claude Cowork on desktop. Access is not automatic: an Owner of the organization has to turn artifacts on first. ZDR does not cover artifacts, so Anthropic advises checking that they fit your data policies beforehand.